**My key has `write:rbac_groups`, yet deleting one old Claude Enterprise group keeps returning 400. Do I need a stronger key?**

Probably not. Look at that group's `source_type` first. If the value is `"scim"`, your identity provider provisioned the group and owns it, so the Admin API refuses to modify it whatever scopes the key holds. Three operations return 400 on such a group:

* renaming it
* deleting it
* changing its membership, whether adding or removing people

Reading a SCIM group still works with the `read:rbac_groups` scope. The `write:rbac_groups` scope takes effect on groups with `source_type: "direct"`, meaning those your enterprise created in claude.ai organization settings or through the API.